Roughly 2.5M Unicode characters, or about 555k words, is what 1M tokens holds on the current Claude tokenizer, and 1M tokens is the size of Claude Fable 5.2's context window. That tokenizer dates from Claude Opus 4.7. A planning figure of about 750k words per 1M tokens describes only the models before Claude Opus 4.7. For a 200k-token budget, the rough equivalent is 150k words.